Two practices improve a heuristic audit draft from Claude Cowork, where Claude scores competitor screens against usability heuristics. The first is adding an example to match: the user drops an example they like into the working folder, and Claude matches its structure and voice. The second is asking Claude to flag uncertainty by adding "flag anything you're not confident about" to the prompt, which shows the reviewer where to look first.